Lucia handles email for a pet supplies shop and would like help building next month's promotion in Bloomreach. Her worry is simple: if she asks Claude to set it up, could a half-finished message go out to customers before she has checked it?

Loomi Connect, the Claude marketplace plugin for Bloomreach Marketing and Search accounts, includes write tools that create and update Marketing campaigns and scenarios as drafts. Nothing in those drafts goes live until it is activated in the Bloomreach UI. Lucia can have Claude create or revise the campaign, and it remains a draft until the activation step is taken in Bloomreach's own interface.

The write tools can also manage related Marketing objects, such as filters and catalog items, where permitted. The draft rule is stated for Marketing campaigns and scenarios. Search merchandising writes behave differently and change the live search configuration immediately for site visitors.